Some agent tools fall outside what a self-hosted NVIDIA OpenShell sandbox can limit, so Anthropic's openshell-policy quickstart handles them at admission. When a work item arrives, the agent is examined as the API reports it, and a session carrying such a tool is turned away unless its profile accepts it. The tools are MCP servers, web search and web fetch. Claude Managed Agents runs them on Anthropic's side, beyond the reach of both the signed network ceiling and the operator's firewall.